The pricing-promotions skill in Anthropic's anthropics/commerce-agents repository tells Claude, acting as the merchant agent, to quote margins rather than compute them. Each margin field has a fixed origin. `margin_pct` comes from pricing context, the data returned by `get_pricing_context`. The fields `margin_before_pct`, `margin_after_pct` and `margin_impact` come from the staged change record. It follows that the note attached when staging a change carries no margin claim.